Some of the engineering software at Amara's firm responds to the third mouse button, the one between left and right, and she is checking whether her automation layer has to support it. It does have a counterpart in the Claude API's beta Messages API: the computer toolset defines a `middle_click` action. Its tool-use block is `BetaComputerMiddleClickToolUseBlock`, identified by `name: "middle_click"` and `toolset_name: "computer"`, and the block's `input` has the type `BetaComputerMiddleClickInput`. The action clicks the middle mouse button at the specified (x, y) pixel coordinate, or at the current cursor position if `coordinate` is omitted. Amara adds a branch for `middle_click` that uses the supplied pixel position when there is one and falls back to the pointer's present location when there is none.